A failed iOS Simulator call in Claude Desktop leaves a label such as `"no_device"` or `"tool_error"`, or the name of the error's type, in Claude Code's OpenTelemetry data; the error message itself is not included. That label lives in `sdk_host.error_type`, which is present when the call's final result put `"false"` rather than `"true"` in `sdk_host.success`. How many milliseconds the call ran is recorded in `sdk_host.duration_ms`. These attributes belong to the `claude_code.host.mobile_simulator.action` event from Claude Code v2.1.213 onward.